**Q: Some servers in the MCP Registry use dates like `2025-06-18` as their version, and my semver parser rejects them. If I have two of those for one server, do I sort alphabetically or try to read the dates?**

Neither. When two versions of an MCP server both fail to be valid semantic versions, an aggregator of MCP Registry listings SHOULD compare their published timestamps to order them. Such strings are legitimate: the registry, currently in preview, lists `2025-06-18` and `2025.06.18` as allowed non-semantic dates. Be careful with `2025.6.18`, which looks similar but counts as a semantic date, so a pair including it doesn't fall under the timestamp rule. A separate rule, listed first, says a version marked "latest" is treated as later.